The claude-tag-troubleshoot plugin for Claude Code has two functions. First, it explains the configuration model of @Claude, the agent that replies when tagged in a connected chat surface. That model covers agents, agent scopes, identity profiles, connections, GitHub repos and custom instructions. Second, it diagnoses why a plugin or skill configured in admin settings isn't loading, and it tells the user how to fix the problem. The diagnosis runs from inside a running session.